**Architecture decision record: what the refund tool accepts from Claude**

*Context.* Our Python agent uses async tools on the Claude API, so a call can stay open while other tools return text. That text can look like the open call's result, Claude sometimes treats it as the real one, and the API cannot prevent this. The refund tool has to stay safe when it happens.

*Options.*

1. Claude passes the payee and amount, and the tool pays them as given. Rejected: a value such as a payee, address or URL should not be used straight from Claude's call.
2. Claude passes the payee, and the tool checks it against a list that we keep. This is a valid pattern for such values.
3. Claude passes an ID, and the tool looks everything up.

*Decision.* Option 3, because we already hold a record for each refund.

```python
approved_refunds: set[str] = set()


def issue_refund(refund_id: str) -> dict[str, str]:
    if refund_id not in approved_refunds:
        return {
            "status": "failed",
            "content": f"Refund {refund_id} has no approval on record. Nothing was paid.",
        }
    # Pay each refund only once.
    # Take the amount and the payee from your own record of the refund.
    return {"status": "completed", "content": f"Refund {refund_id} is paid."}
```

*Consequences.* The approval system fills `approved_refunds`, and the conversation has no means of writing to it. An unapproved ID such as `refund_2abc3def` yields `"failed"` with content saying that nothing was paid; an approved one yields `"completed"`. The loop returns both fields in the call's `tool_result` block. The payment code must make sure that a repeated call for the same ID does not pay twice.